**Quick one: what credential do the CMEK calls need? I assumed my usual Claude API key.**

They need an access token that carries the `org:admin` scope. That requirement covers all three Admin API calls for a customer-managed encryption key (CMEK) on Claude Platform: creating the external key, validating it, and attaching it to a workspace.

Supply the token through the `ANTHROPIC_AUTH_TOKEN` environment variable, and unset `ANTHROPIC_API_KEY`. If both variables are set, the SDK and the `ant` CLI send the API key, so your `org:admin` token isn't the credential that goes out with the request.